Priya, an in-house M&A lawyer, gets the same question from her CFO every Monday: what still stands between us and closing? The closing-checklist skill in the corporate-legal plugin of Anthropic's claude-for-legal GitHub repository is built for that question. Invoked as `/corporate-legal:closing-checklist`, it maintains the deal's closing checklist with status, critical path and days to close. The skill describes itself as self-updating: it ingests new items from diligence findings and schedule builds, tracks their status and surfaces what is blocking. It is meant to be used when someone says "closing checklist", "what's left to close", "checklist status" or "add to the checklist", or on a scheduled status pull. Its stated premise is that a deal closes when everything on the list is done and nothing is missing. Like every output of the plugin, what Priya receives is a draft for attorney review.